An overnight research agent on Claude Managed Agents has stopped at its cap with half the report written, and its owner wants it to finish. Sending events will not help, because no event type lifts a budget pause. The fix is a change to the session itself: give it a budget that exceeds the list cost already consumed, or drop the limit by setting `"budget": null`. Acceptance of that session budget update is enough, and the agent continues the paused work automatically.